**Q: I've done operations consulting for years, and discovery is where the time goes. Which piece of the FDE App plugin handles documenting the current state of a business, and what does it cover?**

That work belongs to the "map" component. The FDE App plugin's listing in the Claude marketplace describes map as the way to "map how a company really runs". By the listing's account, it covers the company profile, the tools and data architecture, the roles, and the workflows along with step-by-step SOPs (standard operating procedures). It also covers interview plans and the intake of three kinds of material: transcripts, documents and exports. In the listing's division of labor, deciding what to change falls to a separate FDE App component named plan, and specifying and rolling out a change falls to the one named scope.